A developer of a podcast-editing agent is ready to require each customer's own credential for billing. He assumes the Claude Console will stop him if some customer isn't ready.

It won't catch that. In Linked billing, part of the beta Claude Platform OAuth, this change means turning off operator-only authentication, the default that lets the operator service account bill linked customers without their OAuth access tokens. The Console checks just three things about the app: that it has `billing:attribution`, `offline_access`, and a default workspace.

Two checks remain for the developer. His token store must hold a refresh token for every linked customer, and his requests with their access tokens must work. If a customer approved without `offline_access`, that customer gets a refresh token by approving again, which replaces the connection without an unlink. He should finish both checks before changing the setting.